Claude asks an engineering firm's simulation MCP server to run load calculations, and a single call often lasts around three minutes. The developer, who runs the Claude Enterprise MCP tunnel stack with Helm, worries about calls that are still open when an upgrade stops a pod.

The relevant Helm value is `gateway.drainSeconds`. It sets how long a tunnel client that is stopping gives open calls to end. The default is 60 seconds, well short of a three-minute calculation, and the highest allowed value is 300. The firm chooses four minutes:

```yaml
gateway:
  drainSeconds: 240
```

Put the line under the `gateway` key that already exists in `values.yaml`. A second `gateway` block would cause Helm to keep only the last one, with no warning. Then apply the change to the running install.